**Default effort level in Claude Code**

The default effort level is the setting at which Claude scales its token usage to what most people would want to spend on a task. Anthropic's guidance, given in Lydia Hallie's July 7, 2026 article on Claude Code, is to use each model's default for most tasks. Effort works as a manual override for how hard and how long Claude works. It should be changed deliberately, when a user has a strong preference for thoroughness or speed rooted in their domain or type of work, and set as a general preference instead of being decided task by task.